**`/commit-push-pr` and dangerous flags in Claude Code**

`/commit-push-pr` became stricter in Claude Code 2.1.229, released on August 12, 2026. Under this command, `git` and `gh` commands that carry dangerous flags stopped being auto-approved. The flags named as examples were `--force`, `--amend` and `--no-verify`, and the list was not limited to those three.